Behind many `unavailable` results from Claude API cache diagnostics is a prompt-affecting request parameter other than `model`, `system` or `tools`. When those three match the previous request but one of the following differs, the `cache_miss_reason` type is `unavailable`:

- `tool_choice`
- `thinking`
- `context_management`
- `output_config`
- `output_format`
- the set of active `anthropic-beta` headers

All six should stay constant for the lifetime of a cached conversation. The request itself is still processed normally.